For the content of a finished Cowork or Claude Code session, Anthropic recommends the Compliance API, which returns retained transcripts one session at a time after the fact. A team that wants individual events delivered to its own infrastructure as they occur uses a streaming option, which is also able to capture prompts and responses. Records from both carry the same organization and user identifiers, so a join between them is possible. The streaming option is OpenTelemetry (OTEL) logging.